Aisha is building an internal dashboard for a hotel group that shows the details of whichever AI agent a manager selects. The agents live on Amazon Bedrock, and she wants to name her data model after what the API really sends back.

The Get Agent (Amazon Bedrock) endpoint of the Claude API beta returns a `BetaManagedAgentsBedrockAgent` object. That object represents a Managed Agents `agent` on Amazon Bedrock. A call to `GET /anthropic/v1/agents/{agent_id}` yields one such object rather than a list. In the example 200 response, the agent's fields sit at the top level of the JSON, as this excerpt shows:

```json
{
  "id": "agent_011CZkYpogX7uDKUyvBTophP",
  "name": "My First Agent",
  "type": "agent",
  "version": 1
}
```

Aisha's detail view therefore parses a single `BetaManagedAgentsBedrockAgent` per request.